`APIConnectionError` in the Anthropic Python SDK (latest version) marks a Claude API request that ended without a response. A network failure and a timeout are both examples. It differs from `anthropic.APIStatusError`, which covers error responses that the API did send. One caution applies to streaming: when a connection drops in mid-stream, this branch might not catch the error.

```python
client = anthropic.Anthropic()

try:
    client.messages.create(
        model="claude-opus-5-6",
        max_tokens=1024,
        messages=[{"role": "user", "content": "Hello, Claude"}],
    )
except anthropic.APIConnectionError:
    print("The request got no response")
```